**Do I need a special API parameter to get more natural-sounding Korean out of Claude?**

The recommended technique is a prompt instruction. For enhanced fluency, ask Claude to use "idiomatic speech as if it were a native speaker." Pair that phrase with an explicit language instruction, since naming the language you want improves reliability. With the Python SDK and Claude Opus 5.6:

```python
import anthropic

client = anthropic.Anthropic()

message = client.messages.create(
    model="claude-opus-5-6",
    max_tokens=1024,
    system="Always respond in Korean. Use idiomatic speech as if you were a native speaker.",
    messages=[{"role": "user", "content": "Write a welcome note for new members."}],
)
```

Placing both instructions in the system prompt keeps them stable across every turn of the conversation.